**Designated point of contact: governmental content removal submissions**

Anthropic's designated email contact for authorities and regulators accepts governmental submissions to remove content. A government authority asking Anthropic to take content down writes directly to that address. The same mailbox is also reserved for official requests for information or documentation and for authorities seeking a point of contact. It does not cover removal requests from users, which go through Anthropic's Illegal Content Reporting mechanisms.